An animation studio keeps its render-troubleshooting agent on in-house hardware, next to the render farm. To let the agent remember past fixes, a Go developer wrote a script that copies a notes folder in before each session and out afterward.

Memory stores can replace that script. On August 19, 2026, Claude Managed Agents sessions running in a self-hosted sandbox, meaning a sandbox that the customer hosts, gained the ability to attach memory stores. The SDK worker handled both directions of the copy: it downloaded each attached store into the sandbox at that store's `mount_path`, and it synced the agent's changes back to the store.

The release named the Python, TypeScript, and Go SDK workers, so the studio's Go setup is covered. The developer attaches the store to the session, and the worker places its contents at `mount_path`.